**Moving down a long list in computer use**

To bring lower rows of a desktop window into view, the mouse wheel has to turn while the pointer is over that window. In Claude's computer use toolset (`computer_toolset_20260801`), such a request carries a position, a direction and a count of wheel clicks:

```json
"input": {"coordinate": [500, 400], "scroll_direction": "down", "scroll_amount": 3}
```

Your application performs three downward clicks at that point. It recognizes the action by two fields of the surrounding `tool_use` block: `"toolset_name": "computer"` and `"name": "scroll"`.